A game studio uses Claude to write dialogue for side characters. Nobody has time to read hundreds of test outputs, so a developer has a second model call score each one against a rubric. The lead writer later notices that long, ornate lines score highly even when they ignore the character's backstory.

The scoring model is an LLM grader, also called a model judge. In an eval of a Claude application, such graders are convenient and usually reasonable, but they can be gamed and they can fixate on surface features. The safeguard is human review of graded examples before the rubric is locked in. The developer pulls several outputs together with the grades they received, shows them to the lead writer, and adjusts the rubric until she agrees that the grades measure the right thing.